The author of a multiplayer game server has never called Claude from Rust. He wants one minimal program that labels a player's bug report before he wires it into the server.

A Messages request in the Claude Rust SDK has three stages: `Client::from_env()?` creates the client, `MessageCreateParams::builder()` assembles the parameters, and `client.messages().create(params).await?` sends them. The module `anthropic::types::messages` supplies `JsonOutputFormat`, `MessageCreateParams`, `MessageParam`, `Model` and `OutputConfig`. This program also uses structured outputs, which make the reply from Claude Opus 5.6 follow a JSON schema.

```rust
use anthropic::{
    Client,
    types::messages::{JsonOutputFormat, MessageCreateParams, MessageParam, Model, OutputConfig},
};
use serde_json::{Value, json};

#[tokio::main]
async fn main() -> anthropic::Result<()> {
    let client = Client::from_env()?;

    let format = JsonOutputFormat::new(json!({
        "type": "object",
        "properties": { "label": { "type": "string" } },
        "required": ["label"],
        "additionalProperties": false,
    }));

    let params = MessageCreateParams::builder()
        .model(Model::ClaudeOpus5_6)
        .max_tokens(1024)
        .messages([MessageParam::user("Label this report: I fell through the map.")])
        .output_config(OutputConfig::new().format(format))
        .build();
    let response = client.messages().create(params).await?;

    let report: Value = response.parse_output()?;
    println!("{report:#}");
    Ok(())
}
```